Hobbyists ask a beekeeping cooperative's assistant things like "my girls seem restless and crowded", and the right function concerns swarm risk. The developer wants lookup by meaning and has already computed embeddings for each function.

The built-in tool search tool on the Claude API comes in a regex variant and a BM25 variant. When the needed method, such as embedding-based retrieval or semantic search, isn't among them, a custom tool search implementation fits. The developer defines an ordinary tool, say `find_hive_tools`, and runs the search client-side. When Claude calls it, the application answers with a standard `tool_result` that holds `tool_reference` blocks:

```json
{
  "type": "tool_result",
  "tool_use_id": "toolu_your_tool_id",
  "content": [{ "type": "tool_reference", "tool_name": "assess_swarm_risk" }]
}
```

The API expands the references into full definitions just as it does for built-in search. Each referenced tool must be defined in the top-level `tools` parameter, normally with `defer_loading: true`.